`IMeetingParticipantsController` is the Zoom Meeting SDK interface for the user list, renaming, removing users and roles; its getter is `GetMeetingParticipantsController()`. `IMeetingWaitingRoomController`, reached through `GetMeetingWaitingRoomController()`, admits or denies users and holds waiting room settings. `IMeetingWebinarController`, reached through `GetMeetingWebinarController()`, offers webinar-specific controls and handles panelists. In the Zoom plugin's singleton hierarchy guide, all three appear in the table of cross-platform controllers.